A small publisher's production editor runs Claude Code unattended each night with `claude -p`. She wrote a mod, an extension that hooks into Claude Code through its `$` calls, which saves a summary of each run. She wants the run to hold off exiting until that last piece of work has finished.

Claude Code 2.1.333 added `$.session.waitUntil` for this case. A mod registers its work through the call, and both `claude -p` runs and SDK runs then wait at exit for that work. The wait has a ceiling of 30 seconds. The editor registers the summary step with `$.session.waitUntil` and keeps it short enough to complete within half a minute, because the run waits no longer than that.